**How do I make my own slash command in Claude Code?**

*I use `/model` and `/clear` constantly and want one for our multi-step release routine.*

In Claude Code, a command is a reusable instruction you run by typing `/name` at the prompt. `/clear`, `/model`, and `/compact` are built-in ones that control the session. To add your own, create files in `.claude/commands/`, or install commands from a plugin. For your case, though, consider a skill: skills are the recommended way to package multi-step commands, and a release routine with several stages fits that description better than a file in `.claude/commands/`.